A logistics company sorts thousands of carrier emails a day and also runs a longer agent that must follow a strict routing rulebook. Both use Claude Haiku 5.5, the model aimed at high-volume, latency-sensitive jobs like classification, extraction and routing. The developer wonders whether one setting serves both.

The effort parameter (`output_config.effort` in the Messages API) trades thoroughness against token use, and Claude Haiku 5.5 accepts all five levels: `low`, `medium`, `high`, `xhigh` and `max`. Its default, `medium`, is the recommended first choice for most work, agentic coding included. The rulebook agent fits `high`, the level for knowledge work, longer agent tasks and strict instruction following.

Going to `xhigh` or `max` is justified only where the company's evals, its own quality tests, show better results. At those two levels the developer should also compare performance, cost and speed against Claude Sonnet 5.6.